**What `office_agents` and `claude_science` identify**

A session whose `product_surface` value starts with `office_agents` came from Claude for Microsoft 365 in Excel, PowerPoint, Word, or Outlook, so code should match it by prefix. The exact value `claude_science` marks a Claude Science session. Claude Enterprise organizations have been able to read both kinds of transcript in beta since August 26, 2026, with no new credential: the Compliance Access Key they already have and the `read:compliance_user_data` scope are enough. These sessions come from the Compliance API's local session endpoints, and the listing request is:

```
GET /v1/compliance/apps/sessions/local
```